# Design note: making variance commentary recur in Claude Cowork

**Goal.** Turn a one-off variance draft in Claude Cowork into something that runs every close, with the same standards for everyone on the team.

**Inputs live in one folder.** Actuals, prior period, budget and chart of accounts sit together in a folder on the analyst's machine. Cowork is pointed at it, reads from it and writes the narrative back to it.

**The folder becomes a project.** Because the task repeats each close, we create a Cowork project from that folder. Instructions, memory and scheduled runs then stay attached to it.

**Standards live in a skill.** A plugin skill such as the Finance plugin's `/variance-analysis` is a starting point. We can edit it with our own practices or save a finished task as a new skill:

```
Make what we've done in this task so far into a skill, or edit the /variance-analysis skill with my feedback.
```

Sharing the result with teammates gives everyone on the close one version, threshold, format and voice.

**Runs are scheduled.** A schedule is created by typing `/schedule` in the prompt or by opening **Scheduled** in the Cowork sidebar:

```
/schedule Every Monday at 9am, if a new actuals file is in FY26-Close, run /variance-analysis against it and write the draft to that folder.
```

**Leadership gets an artifact.** A document is a snapshot. An artifact that Cowork publishes and that reads the actuals through a connector (a direct link to one of our systems) is a link that shows the latest numbers at each opening. Each person who opens it connects their own account.